**Q: New to this. Suppose a field couldn't be read from an ad and comes back null. In the Claude Cookbook moderation pipeline, does null just count as false, so the ad gets approved?**

Null is handled differently from false. The rule engine in the Claude Cookbook guide "Content policy enforcement with Claude" uses three-valued logic, in which an assertion is true, false or unknown. Missing or null values evaluate to unknown, and unknowns propagate through the condition tree the way SQL propagates nulls. A rule that would fire but can't be confirmed yields `needs_review` instead of a confident verdict. For this reason some schema fields, such as `apr_disclosed` in the synthetic ad example, are typed boolean or null on purpose: "couldn't tell" is a legitimate answer.